Isolating every session in a fresh container or VM stops sessions from one Slack channel reading the transcripts and memory of another on your self-hosted runners. That isolation matters in Claude Tag since people who can create or rename channels are able to fit a name to your pattern, which can bring new sessions from that channel onto your runners. The environment should therefore be safe for any covered channel, across all connected workspaces if the rule spans them. These precautions apply when you set an environment on a channel rule.